**Retire a Claude workspace from Python. How?**

Archive it through the Admin API. With the Anthropic Python SDK and an Admin API key in `ANTHROPIC_API_KEY`, pass the workspace ID to `archive`:

```python
import anthropic

client = anthropic.Anthropic()

workspace = client.organization.workspaces.archive("wrkspc_01JwQvzr7rXLA5AGx3HKfFUJ")

print(f"id: {workspace.id}")
print(f"archived_at: {workspace.archived_at}")
```

The call returns the workspace, including `id` and `archived_at`. Check the ID before you run it, because archiving can't be undone. Within seconds every Developer API key created for that workspace is archived too, and keys scoped to the organization can no longer act in it. Historical data is kept for reporting. The default workspace cannot be archived.